**Q: My batch script launches a dozen workers simultaneously with an identical cached prefix. First wave: zero cache reads. What's the fix?**

A: Stagger the launch. A Claude prompt cache entry becomes available only after the first response starts, so requests sent together at the outset have no entry to read and forgo cache hits. Restructure the script in three steps:

1. Send one request containing the shared prefix, marked with `cache_control`.
2. Wait for its response.
3. Release the remaining eleven workers in parallel.

By then the entry exists and the later requests can read it. Don't delay too long before step three, since an entry's default lifetime is 5 minutes unless you set the 1-hour duration.